When a Zoom integration succeeds for its developer and fails for other users or accounts, four causes are the usual suspects. The other account may have a different plan or enabled features. An admin role or privilege may be missing. The token may hold only a user scope where the endpoint demands an `:admin` scope. Or the app may be using `me` semantics that are wrong for its app type. These are listed in step 5 of the Token and Scope Troubleshooting guide in the partner-built Zoom plugin for Claude.